# Self-check: four predictions about sessions with open workflow runs

Each item describes a client action in Claude Managed Agents (beta). A workflow run is the background execution of a program that the agent wrote, and it is open until its `workflow_run.status_ended`. Predict the outcome, then read the answer.

**1. A run is paused at the budget. One session update sends a higher `budget` and a new `agent`. Does the budget change apply?**
No. An update to the session's `agent` is refused with 400 while any run is open, and the request is rejected whole, other fields included. Have the agent stop its runs, or wait for every run to end, before changing `agent`. The underlying agent can still be updated, though the session goes on using its own copy.

**2. The budget is raised only so that a "stop your runs" message gets accepted. Do the runs stay paused meanwhile?**
Not necessarily. Raising or removing the budget resumes the runs that the budget paused. Runs that an interrupt also paused are the exception.

**3. A client holds a run thread's custom tool call until `session.status_idle`. What can go wrong?**
The idle may not come soon, because other working threads can keep the session `running`. If the server archives the thread first, the result has no effect and can return 400. Answer when the event arrives.

**4. A tool result gets 400 and a tool confirmation gets 200. Which needs a retry, and which proves success?**
Possibly neither. For the 400, check the thread in the thread list, and discard the result if the status is `terminated`. The 200 is also what a too-late confirmation receives, so it doesn't establish that the tool ran.